Lucía, a technical writer, has collected her engineering department's general know-how on designing APIs, handling errors and choosing test approaches. The material applies to many projects and is tied to no single tool. She wants to package it in a Claude Code plugin.

Topic-based skill organization fits, according to the component-patterns reference in the plugin-structure skill of Anthropic's plugin-dev plugin. Each skill is a directory under `skills/` that contains a `SKILL.md` file and covers one specific topic:

```
skills/
├── api-design/
│   └── SKILL.md
├── error-handling/
│   └── SKILL.md
├── testing-strategies/
│   └── SKILL.md
└── performance-optimization/
    └── SKILL.md
```

The reference recommends this arrangement for knowledge-based skills, for educational or reference content, and for broad applicability. It also says that Claude Code loads a skill when the task context matches the skill's description. Lucía makes one directory for each subject in her collection.